**`extra_criteria`**

`extra_criteria` is an argument of `run_evaluation`, the method on the Python `PromptEvaluator` class in Claude Academy's "Claude with Amazon Bedrock" course that grades a prompt's output. It lets you add criteria that guide the grading. The course's athlete meal plan example uses it to require a daily caloric total, a macronutrient breakdown, and meals with exact foods, portions and timing:

```python
results = evaluator.run_evaluation(
    run_prompt_function=run_prompt,
    dataset_file="dataset.json",
    extra_criteria="""
    The output should include:
    - Daily caloric total
    - Macronutrient breakdown
    - Meals with exact foods, portions, and timing
    """
)
```